**Q: A subpoena and a demand letter both landed on my desk today. I take it litigation-legal has a separate triage command for each?**

Yes. Anthropic's litigation-legal plugin, in the anthropics/claude-for-legal repository, triages the two kinds of inbound document separately, and each command takes a path:

```
/litigation-legal:demand-received [path]
/litigation-legal:subpoena-triage [path]
```

For the demand letter, `demand-received` provides an options analysis, cross-checks your portfolio and hands off to matter intake or demand intake. For the subpoena, `subpoena-triage` classifies it, examines scope, burden and privilege, and produces an objections framework and a compliance plan.